Fetching pull requests and creating comments is done with the gh CLI, never with web fetch, when Claude follows the review command of Anthropic's code-review plugin. The permitted Bash commands are `gh pr view`, `gh pr diff`, `gh pr list`, `gh pr comment`, `gh issue view`, `gh issue list` and `gh search`, each written in the form `Bash(gh pr view:*)`. One MCP tool, `mcp__github_inline_comment__create_inline_comment`, completes the set. These eight entries make up the `allowed-tools` frontmatter setting of `/code-review` in anthropics/claude-plugins-official.